**Next steps after the Hello World Zoom App**

The Hello World Zoom App quick start in the Zoom plugin closes with three suggested next steps. The first is to add In-Client OAuth for seamless re-authorization, covered in `in-client-oauth.md`. The second is to add the Layers API for immersive experiences, covered in `layers-immersive.md`. The third is to review security headers for approval in the Zoom Marketplace.